Effort levels, which set token spending in the Claude API, need a retest after a migration to Claude Sonnet 5.6. Their calibration differs from that of Claude Sonnet 5.5, and the default of `medium` is one level under the default of earlier Sonnet models that support effort. To move Claude Sonnet 5.6 to another level during a conversation and retain the prompt cache, use per-message effort, which is offered on supported platforms.